A product manager at a software company does not use Google to measure visitors. Her marketing site runs Plausible and her application sends its events to Amplitude. She assumes that a web analytics add-on for Claude will be about Google alone.

Windsor.ai for Web Analytics, a plugin in the Claude marketplace, includes a skill for her case called product-analytics. It reads web and product analytics data through Windsor.ai from eight tools: Microsoft Clarity, Matomo, Plausible, Piwik PRO, Yandex Metrica, Adobe Analytics, Amplitude and Mixpanel. The data it reads includes visits, pageviews and sources. Both of her tools are on that list, so she can ask Claude where the marketing site's visits came from or how many pageviews it had, and the product-analytics skill is the one that applies.